**Q: Halfway through a session I realized the agent needs another MCP server and different tool permissions. Do I have to publish a new agent version and start over? And would a change leak into my other sessions?**

Neither. With Claude Managed Agents (beta, header `managed-agents-2026-04-01`), you can update `agent.tools` and `agent.mcp_servers` on an existing session, and no new agent version is required. That covers permission policies as well as per-tool web settings such as domain filters.

The change is local to that one session. The underlying agent keeps its saved configuration. In the Python SDK, the call is `client.beta.sessions.update`, with the new values passed in `agent`. The session has to be `idle` with no open workflow run, and each array that you send replaces the previous one entirely.